**I've been reading through the support-desk example run in anthropics/single-agent-loop-kit, and I'm guessing that once the returns subagent was gone, the main agent was just trusted to check eligibility before making a return. Is that how it went?**

No. When the v1 change folded the returns subagent into the main agent, return eligibility was enforced inside the `create_return` tool, so the rule sits in the tool that creates the return. The main agent can still call `check_return_eligibility` as well. The same change altered routing: the returns route and the router rules were removed, and the router was allowed to answer and to call tools itself.